Each saved agent available to a workflow run's plan in Claude Managed Agents appears resolved to one specific version in the enabled workflows object, `BetaManagedAgentsMultiagentWorkflowsEnabled`. An entry in its `predefined_agents` array carries the type `"agent"`, a string `id`, and an int32 number `version`, as in this example with placeholder values:

```json
{ "type": "agent", "id": "<agent-id>", "version": 1 }
```

The beta Agents API names this entry type `BetaManagedAgentsAgentReference`.